A university lab manager has a mixed row of workstations: several on Ubuntu 22.04, two on Debian 11, an arm64 machine on Debian 12, and one running a Debian-based derivative. Before promising students a graphical Claude app, he wants to know which machines qualify.

The Claude desktop app for Linux, currently in beta, has two system requirements. The distribution must be Debian-based, specifically Ubuntu 22.04 or later or Debian 12 or later, and the processor architecture must be x86_64 or arm64.

By those rules, the Ubuntu 22.04 workstations qualify provided they are x86_64 or arm64, and the arm64 Debian 12 machine qualifies too. The Debian 11 machines fall below the minimum version. The derivative is uncertain: other Debian-based distributions that meet the requirements may work, but they aren't officially tested.